**Do people have to register on my website before they can add my connector in Claude?**

Not necessarily. With signing in with Claude, which is in beta, a new user can create an account for your application during the same flow in which they add your connector. They use their Claude account to sign up.

The offer appears as a dialog box with a **Continue with Claude** choice. People see it when they add your connector from the Connectors Directory or from a chat suggestion, though some people never see the dialog box. You have to build support for this flow, and your connector must qualify. For example, it needs a published, Verified listing. Because this is prerelease software, its behavior can change and it might not suit production use.